Sofia, an epidemiologist, had Claude build a figure from a dataset, but she can only look at it. To compare different groups she keeps asking for new versions. The Claude Academy course AI Fluency for Scientists (beta) suggests a follow-up prompt, sent in the same chat once the figure has been checked against the data:

```text
Now make this figure more interactive, so that I can explore the data and not only look at it. Let me choose what is shown and what is compared, step or play through it, and click any point to see the values behind it.

Then give me one question about this data that I could only answer by playing with the figure.
```

The closing request gives Sofia a specific question to pursue with the new controls.